`fallbacks` is the request field you send when using server-side fallback on the Claude API. Inside a message thread (beta), where later requests send only new messages, its presence has to be consistent. Either the create request and every continue request include `fallbacks`, or no request of that thread does. Decide before sending the create request, since introducing the field on a later turn, or dropping it after the first, breaks the rule.